**Worked example: organization and Managed Agents resources in one Terraform configuration**

A team has an existing workspace on the Claude API. It wants one configuration that manages its agent environment along with organization resources such as workspace members, using the Anthropic Terraform provider (`anthropics/anthropic`, beta). The two kinds need different credentials, so the configuration has two provider blocks.

```hcl
variable "organization_id" {
  type = string
}

provider "anthropic" {
  organization_id = var.organization_id
}

provider "anthropic" {
  alias           = "admin"
  organization_id = var.organization_id
  profile         = "admin"
}

resource "anthropic_beta_environment" "dev" {
  name   = "my-dev-env"
  config = { cloud = { networking = { limited = {} } } }
}
```

The second block carries `alias = "admin"`, the organization ID and a `profile` naming an organization-level `ant` CLI profile. Every organization resource and data source selects it with one extra line:

```hcl
provider = anthropic.admin
```

That block has no `workspace_id`, because a block with an organization-level credential can't set it. The one exception, from provider 0.2.0, is an API key that is neither scoped to a workspace nor an Admin API key; it acts in the workspace that `workspace_id` names.

The environment has no `provider` line and so uses the unaliased block. As a Managed Agents resource it needs a credential acting in one workspace, and a plain `ant auth login` qualifies. At a terminal the unaliased block takes whichever profile is active, which means the workspace login has to be active.

Creating the `admin` profile with an `org:admin` login makes `admin` active. The team therefore notes the profile marked `*` in `ant profile list` before that login and restores it afterwards with `ant profile activate <profile>`. If nothing or `admin` was marked, another workspace login is activated; if none exists, `ant auth login --profile default` creates one.